A team lead taking over a department asks a colleague two things about one of its projects: what material has been added to it, and who has been given access. The colleague, who works with Anthropic's Compliance API, needs to know which calls produce each answer.

Two endpoints nested under the project's path do it:

```
GET /v1/compliance/apps/projects/{project_id}/attachments
GET /v1/compliance/apps/projects/{project_id}/collaborators
```

List project attachments, the first, returns the files and documents attached to the project. List project collaborators, the second, returns three kinds of entries: users, groups, and organization-wide grants on the project. That third kind matters for the team lead's question, because the collaborators list shows grants made to the whole organization as well as named people and groups. The colleague fills in the same `project_id` for both requests and passes along one list of material and one list of collaborators.